The audio-guide team at a museum software vendor keeps everything in one workspace, including the key that its build jobs use. A developer plans to reuse that key to fetch daily figures on how colleagues use Claude Code.

Those figures come from the Claude Code Analytics API, whose endpoints belong to the Admin API, and the workspace key won't work there. Neither will any other key limited to one workspace. The credentials that do work are these:

- a Console Admin API key
- an access token with the `org:admin` scope
- a personal or service account key scoped to the organization

In the third case, the key has the permissions of the user or service account that it belongs to. With a Console Admin API key, the developer sends the value in the `x-api-key` header when calling `/v1/organizations/usage_report/claude_code`.